**How do I detect a tool call, and where are the arguments?**

*New to the Claude API. I defined a weather tool, but I don't know what to look for in the reply.*

Check `stop_reason` first. When Claude calls a client tool (one that your own code runs), the value is `tool_use`, and the response's `content` holds one or more blocks of type `tool_use`:

```json
{
  "type": "tool_use",
  "id": "toolu_01A09q90qw90lq917835lq9",
  "name": "get_weather",
  "input": { "location": "San Francisco, CA", "unit": "celsius" }
}
```

The arguments are in `input`, an object that conforms to the tool's `input_schema`. The `name` field tells you which tool is being used. Keep the `id` too: it uniquely identifies this block, and you use it later to match your result to the call. Loop over all of `content`, because several `tool_use` blocks can arrive together.